A student contributor wants feedback on his pull request before the maintainers see any remarks on it. The `/code-review` command of Anthropic's code-review plugin (anthropics/claude-plugins-official) suits this by default, because it posts nothing to GitHub unless the `--comment` argument is given.

```bash
/code-review
/code-review --comment
```

In both forms, the command prints a summary to the terminal. It lists each issue with a brief description, or states "No issues found. Checked for bugs and CLAUDE.md compliance." when there are none. CLAUDE.md files are the repository's guideline files. Without `--comment`, the command stops there.

Adding `--comment` leads to one of two outcomes. If no issues were found, the command posts a summary comment using `gh pr comment` and stops. If issues were found, it continues to its last steps and posts inline comments on the pull request.